Anthropic's loss of decryption during a key outage ends when the service holding the key is reachable again. So if AWS KMS, Google Cloud KMS, or Azure Key Vault can't be reached and your Claude Platform workspace's key has stopped working, put your effort into restoring access to that service. The key involved is the customer-managed key (CMEK), and the data it protects stays unreadable to Anthropic until access returns.